**How many Claude models have classifier refusals on each cloud? Just the counts, Messages API.**

From most to fewest:

- Claude Models on Google Cloud (Anthropic managed or Google managed): twelve
- Microsoft Foundry (hosted on Anthropic): twelve
- Amazon Bedrock (bedrock-runtime): eleven
- Claude Platform on AWS: nine
- Amazon Bedrock: eight
- Microsoft Foundry (hosted on Azure): five

These numbers count the models for which safety classifiers, the checks that run on requests and responses, can end a Messages API response with `stop_reason` set to `refusal`. A shorter list isn't always a subset of a longer one: Amazon Bedrock's eight include Claude Mythos 5, which the eleven on bedrock-runtime leave out.